Custom data retention for Claude Cowork scheduled task runs is a change that Anthropic announced in its Claude changelog on December 8, 2026. The entry says that on Enterprise plans, custom data retention periods, the lengths of time an organization chooses to keep its data, now cover most Cowork scheduled task runs. The wording is "most," so the coverage does not extend to every run. Anthropic filed the entry under the IT and admins department and the Enterprise account type.